A support engineer, Nadia, is building a Claude Code mod that looks up tickets. It needs to know which region is set in her environment, and it should use the ticket tool on an MCP server that her session is already connected to, without her writing a second client.

Two namespaces of the mods API, the `$` argument of every hook, fit. `$.env` has `get` and `set` for environment variables. The variable's name must be written as a string literal:

```javascript
const region = await $.env.get('SUPPORT_REGION')
```

A name assembled at run time, or held in a variable, doesn't meet that rule, so Nadia spells out each name she needs in the call itself.

For the lookup, `$.mcp` has `call`, which calls a tool on a connected MCP server. Her mod uses it to reach the ticket tool.